**I figured the API silently drops options a model can't handle. So I can paste the old settings into my managed agent's model upgrade and let it sort things out?**

It won't drop them. If an update to a Claude Managed Agents (beta) agent includes a setting that the new model doesn't support, the API responds with a 400 error and leaves the agent as it is. Suppose you send `"speed": "fast"` for a model without fast mode: the request fails, and the agent keeps its existing model and settings.

To finish the upgrade, remove or change the unsupported setting and send the update again. Keep the supported settings in the `model` object, since the update replaces the whole value and resets whichever of `effort`, `speed`, and `inference_geo` you leave out.